Passing scores on one traffic class say nothing about a Claude API code path that the eval never runs. What happens next depends on the kind of change. A change that lowers spend without lowering output quality, known as a free win, may go ahead with a cost-only measurement that is reported as such. A change to effort, budgets or model exchanges cost for intelligence, so on that untested path it remains an unapplied proposal.